"Exposed" and "interface residue" have fixed numeric meanings in the Binder Gauntlet developability descriptors. A residue is exposed when its relative accessibility is ≥ 0.20 in the binder alone, without the partner. An interface residue is one that loses at least 1 Å² of accessible surface when the partner is present. The back-tests page (`binder-gauntlet/backtests.md`) applies both definitions in its structure-based descriptors, for example when counting Met and Trp residues that are exposed or in the interface.